**`replacingOccurrences` in the Zoom plugin's Swift PKCE code**

`replacingOccurrences(of:with:)` is chained three times after `base64EncodedString()` in the Swift example of the Zoom plugin's PKCE (Proof Key for Code Exchange) guide, in Anthropic's knowledge-work-plugins repository. The chain converts standard base64 to URL-safe form: "+" becomes "-", "/" becomes "_", and "=" padding is removed. It is applied to both the `code_verifier` (the random secret) and the `code_challenge` (its SHA256 hash).

```swift
let verifier = Data(buffer).base64EncodedString()
    .replacingOccurrences(of: "+", with: "-")
    .replacingOccurrences(of: "/", with: "_")
    .replacingOccurrences(of: "=", with: "")
```